**Load test result: the first Claude Managed Agents session on my self-hosted VM runs fine, but a second one with the same memory store gets turned away. Bug?**

That is expected behavior. The SDK worker, `EnvironmentWorker`, downloads each attached memory store to a directory under `/mnt/memory/` whose path comes from the store's name. Both sessions therefore need the identical path, and the worker refuses a work item when something already exists there. While the first session holds the directory, the second cannot mount that store on the same host.

Give every session its own sandbox. With the container-per-session pattern, where a poller on the host starts a fresh container for each claimed work item, each session gets a separate sandbox and the conflict disappears with no extra work.